Claude Mythos Preview is a research preview offered on Microsoft Foundry. Access is by invitation, so it is available to invited customers and not to every Foundry customer. It is named separately from Claude Mythos 5.2, Claude Mythos 5.1 and Claude Mythos 5, which Foundry lists as models with limited availability.